# How to answer AskUserQuestion from a PreToolUse hook in Claude Code

`AskUserQuestion` puts multiple-choice questions to the user, and `ExitPlanMode` asks the user to approve a plan. Both tools require user interaction. A `PreToolUse` hook, which fires before the tool executes, can supply the answer so that no prompt appears.

**1. Make sure the tool is offered.** In non-interactive mode with the `-p` flag, Claude Code offers these two tools only when the run has a permission host, meaning something that can receive the prompt. An Agent SDK `canUseTool` callback qualifies, as does an MCP tool passed with `--permission-prompt-tool`.

**2. Read the call.** The hook receives the tool's input on stdin.

**3. Get the answer.** Show the question in your own UI and collect the choice.

**4. Allow the call with the answer attached.** Return `permissionDecision: "allow"` along with `updatedInput`. For `AskUserQuestion`, send back the original `questions` and add `answers`, an object whose keys are the question texts and whose values are the chosen answers:

```json
{
  "hookSpecificOutput": {
    "hookEventName": "PreToolUse",
    "permissionDecision": "allow",
    "updatedInput": {
      "questions": [
        {
          "question": "Which framework?",
          "header": "Framework",
          "options": [{"label": "React", "description": "Component library"}, {"label": "Vue", "description": "Progressive framework"}],
          "multiSelect": false
        }
      ],
      "answers": {"Which framework?": "React"}
    }
  }
}
```

The tool then runs without prompting, with `React` as the answer.

**Where this technique stops.** An MCP server can mark one of its tools with `_meta["anthropic/requiresUserInteraction"]`. A hook that allows such a call cannot skip its approval prompt, whether or not it includes `updatedInput`.